**`left_out_conversations_and_projects_too_large`**

`left_out_conversations_and_projects_too_large` is a field on the `user.web_data_export_completed` activity in the Claude for Government Compliance API. It counts chats and projects that were too large to import from Claude for Government Web. Release 2026.11.10.1 changed that import on Claude Desktop 4.29.0 or later so that an oversized chat or project is left out instead of failing the whole import. The member sees a "Not imported:" chat that tells them to contact their administrator.